IT, HR, finance and real estate integration after a deal closes stay in the hands of the business functions that own them. A legal team still has touchpoints in that work and needs to know when its input is required. Recording those touchpoints and raising a flag when legal input is needed is as far as the integration-management skill goes; this skill, in Anthropic's corporate-legal plugin, lists managing business workstreams among the things it does not do.